A birdwatching trip planner on `claude-fable-5-1` runs server tools and is sometimes refused partway through. Its developer resends the original request, untouched, to another model on the Claude API, assuming that the finished tool work carries over.

With fallback credit (beta, `fallback-credit-2026-07-01`), the retry redeems the refusal's `fallback_credit_token`. After server tools ran, that token may have to continue the response, and a retry that starts over is handled by mode. `strict` rejects it with a 400 error. `best_effort` serves it, so the server tools execute again and are billed a second time.

The `reason` `continuation_only` in `usage.fallback_credit` names this case. The fix, within the token's 5 minutes, is to add the refused `content` as an assistant message. Before sending it, drop client `tool_use` blocks that have no `tool_result`, drop any earlier `fallback` block, and strip trailing whitespace from a final `text` block.